"Can we stream the agent's reasoning into a ticker?" asks the product owner of a chess-analysis site on Claude Managed Agents. The developer subscribes, sees one opening event, and waits for text that never comes.

Nothing is broken. With event deltas (beta, header `managed-agents-2026-04-01`), a previewed `agent.thinking` event produces only an `event_start`, which signals that a thinking block has started. No `event_delta` events follow. The buffered `agent.thinking` event that concludes the preview is a progress signal and carries no thinking content either.

What the site can build is a status indicator. In the Python SDK:

```python
with client.beta.sessions.events.stream(
    session.id, event_deltas=["agent.thinking"]
) as stream:
    for event in stream:
        if event.type == "event_start":
            print("Thinking...")
        elif event.type == "agent.thinking":
            print("Done thinking")
```